`check_domain_availability` and `suggest_domains` are the two domain tools in the GoDaddy plugin for Claude. They are the first two entries in the tool list on the plugin's Claude marketplace page. Finding domains is one of the tasks the listing says a user can do from chat, alongside exploring products, setting up email and managing a GoDaddy store.